**Reference: patterns that the Security Guidance plugin detects**

The Claude plugin marketplace lists Security Guidance (claude.com/marketplace/plugins/security-guidance) as a plugin that gives security review to Claude-generated code. Its listing says that it detects eight major vulnerability categories, including the ones in this table.

| Pattern or location | Risk named in the listing |
|---|---|
| GitHub Actions workflows | Command injection |
| `child_process.exec()` | Unsafe calls |
| `eval()` and `new Function()` | Usage of either construct |
| `dangerouslySetInnerHTML` and `innerHTML` | XSS vectors |
| Python pickle | Deserialization risks |
| `os.system()` | Command injection |

Command injection means that untrusted input ends up being run as part of a command. XSS, or cross-site scripting, means that untrusted content ends up running as script in a web page.

The listing also gives three examples of the warnings that a user might see, and each one matches a row of the table:

- **Shell injection.** The plugin suggests replacing `child_process.exec()` with `execFileNoThrow()` to prevent shell injection.
- **XSS.** Code that uses `innerHTML` or `dangerouslySetInnerHTML` draws an alert about XSS risks.
- **Workflow files.** Editing a workflow file draws a warning about GitHub Actions injection.

The first of these names a replacement function. The second is tied to the use of two identifiers in the code, and the third is tied to the kind of file that is being edited.